**`Path is a file; skills entries must be directories containing SKILL.md`**

`claude plugin validate` in Claude Code prints this when a `skills` entry in the plugin manifest names the `SKILL.md` file rather than the directory holding it. Each skill is a directory that contains `SKILL.md`, so change the entry to that parent directory. If the `SKILL.md` sits at the plugin root, use `.` as the entry.